# Worked example: three payroll providers, one Friday deadline

Claude Academy illustrates vendor comparison with a buyer who uploads proposals from PayFlow Pro, TeamSync HR and WorkForce Central to Claude.

**The request.** The buyer gives the deadline (Friday) and the audience (the CFO), then asks for a comparison of base monthly costs and fees, onboarding timelines, contract lengths and terms, key feature differences, and support options. The prompt also asks Claude to flag hidden fees, concerning contract terms and major feature gaps.

**The spreadsheet.** Claude produced four tabs:

| Tab | Contents |
|---|---|
| Pricing Comparison | Monthly costs by component, annual total with first-year costs including onboarding, cost per employee |
| Features Matrix | Included features versus paid add-ons |
| Contract Terms | Length, cancellation notice, early termination penalties, price lock guarantees |
| Integration & Support | QuickBooks and Slack integration, support hours, whether there is a dedicated rep |

**The red flags.** Alongside the file, Claude listed three items to discuss:

- WorkForce Central had a 24-month contract with a 90-day cancellation notice.
- TeamSync HR's $500 implementation fee was buried on page 8 of its proposal.
- PayFlow Pro's benefits admin required 5+ employees, a minimum that the buyer met with 20.

**The recommendation.** Claude matched each vendor to a priority. PayFlow Pro, being month-to-month, suited a buyer who values flexibility. WorkForce Central's flat rate became attractive if the company was certain to scale past 30 employees that year. TeamSync HR was the most expensive but had the tightest Slack integration.